**Worked example: creating a Confluence Cloud page in the space `ENG`**

This example follows the rules in the endpoint reference of the confluence-api skill, from Anthropic's claude-tag-plugins repository. The goal is a new page in a space whose key is `ENG`, created with `POST /api/v2/pages`.

The first obstacle is the key itself. String space keys such as `ENG` belong to the v1 API, whereas v2 identifies spaces, pages and comments by numeric strings. The space's numeric ID is looked up via `?keys=ENG`. Suppose the lookup returns `123` and the intended parent page is `12345`.

Both IDs go into the body in quotation marks. The v2 fields `spaceId` and `parentId` must be strings, and `{"spaceId": 123}` would be answered with a `400`.

```json
{"spaceId":"123","status":"current","title":"Other Page","parentId":"12345",
 "body":{"representation":"storage","value":"<p>Heads up.</p>"}}
```

Here the content is in `storage` format, which is XHTML. Choosing the `atlas_doc_format` representation instead adds a step, because its `value` is a nested JSON string and not a JSON object. The document, held in `$adf`, is stringified when writing:

```
jq -n '{representation:"atlas_doc_format", value: ($adf | tojson)}'
```

Reading such a page back reverses the operation:

```
jq '.body.atlas_doc_format.value | fromjson'
```

One more condition decides whether the create succeeds. Confluence titles are unique within a space, so if `ENG` already holds a page titled "Other Page", the request returns `400` with the message "A page with this title already exists".